An internal dashboard built by Dmitri is meant to show how Claude actually behaves in each Slack channel. His workaround was to guess the missing values by hand whenever a channel left a setting blank.

The beta Get Slack Channel endpoint for Claude Tag in the Claude API can do that resolution for him. Its optional boolean query parameter `include_inherited`, set to `true`, makes `settings` hold what applies in the channel once the settings levels above it are taken into account, and every member of `sources` names the level a value comes from:

```
GET /v1/organizations/claude_tag/slack_channels/{id}?include_inherited=true
```

Dmitri's dashboard also needs to handle one failure. If a settings level could not be read, the request fails with HTTP 503 rather than resolving against that level.